**`off reason=betas_off`**

`betas_off` can appear as the reason on the `auto mode server check` line that a Claude Code self-hosted runner logs when a session's model request went without auto mode's server-side review. Once your proxy or gateway accepts beta features, remove `CLAUDE_CODE_DISABLE_EXPERIMENTAL_BETAS` where it is set. If that variable isn't set, report an issue. Self-hosted environments are in public beta on Team and Enterprise plans. The runner and the session both need Claude Code v2.1.341 or later for this check, and the wording of the line can change in any release.